No temporary file is needed when the text to upload exists only as a `String`, for example meeting notes typed into a form. Using the Anthropic Java SDK, take the string's bytes, set a file name and the content type `text/plain`, and supply the bytes as a stream. The wrapper that does this is `java.io.ByteArrayInputStream`.

```java
String notes = "content";

FileUploadParams params = FileUploadParams.builder()
    .file(MultipartField.<InputStream>builder()
        .value(new ByteArrayInputStream(notes.getBytes()))
        .filename("document.txt")
        .contentType("text/plain")
        .build())
    .build();
```